Where a message is sent from can decide whether a Claude Managed Agents (beta) session with async tools accepts it. The developer's application is the right sender. A `user.message` event that fails with a 403, or sometimes a 400, may have been sent with the wrong kind of credential: one that is limited to a single session, or one that Anthropic issued to the environment of the agent.